**Q: A colleague told me the updated Claude voice mode works on desktop and web too, but that the phone is the better way to use it. Is she right?**

She is. Anthropic released the July 23, 2026 update to Claude's voice mode in beta to all chat users on mobile, desktop and web, and noted that it works best from your phone. To start a voice conversation in the Claude mobile app, tap the sound wave icon. That beta update added Claude Opus and Claude Sonnet alongside Claude Haiku, access to connected tools, and many more languages.